Planning a Zoom project involves two separate questions: which Zoom developer product to use, and how an idea becomes a plan for implementation. The Zoom Plugin in the anthropics/knowledge-work-plugins repository has an entry skill for each one. Product choice is handled by `skills/plan-zoom-product/SKILL.md`, and the move from idea to implementation plan belongs to `skills/plan-zoom-integration/SKILL.md`.